Ferry crews use a Python logbook assistant over a patchy link at sea. The developer wants it to give up quickly when it cannot even reach the Claude API, while allowing more time for sending a long log entry. A single number for everything feels too blunt.

The `timeout` setting of the Anthropic Python SDK accepts two kinds of value. A float is a number of seconds, and an `anthropic.Timeout` object gives granular control, with separate `read`, `write` and `connect` values:

```python
import anthropic

# A float, in seconds
client = anthropic.Anthropic(timeout=20.0)

# Granular control
client = anthropic.Anthropic(
    timeout=anthropic.Timeout(60.0, read=5.0, write=10.0, connect=2.0),
)
```

The second form fits the ferry app, since `connect=2.0` is kept short while `write=10.0` is longer. Either form replaces the SDK's 10-minute default, and a timed-out request raises `anthropic.APITimeoutError`.